Kwame, a retired bus driver, gets an email from Claude saying a stranger has invited him to open an artifact, a piece of shared content made in Claude. He doesn't recognize the sender and wants both the invitation and any future ones from that person gone.

Reporting the invitation does this. Kwame first signs in to Claude with the email address the invitation was sent to. He then clicks "Report this invitation" in the email, or "Didn't expect this? Report this invitation" on the invitation page. The report declines the invitation and blocks further invitations from that person, who isn't notified. The sign-in address matters: a report made while signed in with a different address blocks the sender for that account but leaves this invitation undeclined.